**Need the exact command to read a tunnel test result. Claude Enterprise MCP tunnel, Docker Compose. Can I run it after lunch?**

No, run it straight after the test. The command reads the log of `mcp-proxy`, the proxy in the tunnel stack, and keeps the lines for finished requests:

```bash
docker compose logs --since 2m mcp-proxy | grep "request completed"
```

Because of `--since 2m`, it covers only the last 2 minutes, so run it within 2 minutes of the tool call that a member makes through the tunnel's connector in claude.ai. An hour later, that call is outside the window and its line won't appear. If you miss the window, have the member repeat the call, then run the command again.